Two outcomes follow from detaching a customer-owned bucket with the Admin API, and they have different triggers. Leaving Enterprise Frontier Safeguards (EFS, in beta) comes from `safeguards_storage` being `internal`; once that is in effect, Anthropic-managed storage receives the workspace's new Sealed Safety Data, unless the workspace goes back to Legacy Zero Data Retention (Legacy ZDR). The end of Transcripts and Safety Case files arriving in your bucket from that workspace comes with both `safeguards_storage` and `transcripts_storage` set to `internal`.